**Marking which MCP tools read and which change data**

Anthropic's connector directory wants each tool in a submitted MCP connector labeled by its effect on data. A tool that updates a record or removes one is marked with `destructiveHint: true`. A tool that only looks things up carries `readOnlyHint: true`. The hint alone isn't enough, because all tools, whatever they do, also need a `title`. Together these fields are the tool annotations, and no tool on the submitted server is exempt from providing them.